Approval from one domain list is not enough for either web tool in Claude Managed Agents. If an agent's tool permits a site and the organization does not, or the reverse, the search result is withheld from the agent or the URL does not pass, and redirect targets face the same test. This held for `web_search` and `web_fetch` alike by October 20, 2026. The two checks are the tool's `allowed_domains` or `blocked_domains` list and the organization's restrictions on the Claude Console's **Capabilities** page.